A compliance counsel at a regional lender wants a first draft of a policy fix, but she only has the first half of the new regulation copied from an email. She wonders whether that is enough to start.

The `/regulatory-legal:policy-redraft` skill, part of the regulatory-legal plugin in Anthropic's claude-for-legal repository, drafts a proposed marked-up fix for a gap between a policy and a rule. It accepts the rule text in one of three forms. The first is output from the plugin's `policy-diff` skill, where the rule is already extracted and tagged. The second is a fetched regulation, noted with a provenance tag that records where it came from. The third is text the user pastes in, which gets tagged `[user provided]`. Her pasted excerpt would carry that tag, and because it is partial, Claude is told to ask her how to proceed rather than fill in the rest.